A retention period in Claude Desktop is a length of time after which old chats and tasks are deleted. An organization that deploys Claude Desktop with its own model provider can set one. For a Cowork project, the chats and tasks stay until nobody has used the project for that long. They are then deleted along with the files Claude saved in them outside your folders. The project itself remains, with its other files, instructions, and memory.